**Q: A colleague told me etoro has a tool that fixes bugs in its phone app unattended. I think the name was AutoFix. Did I get that right?**

Yes, that matches what Anthropic's etoro case study reports. AutoFix is an etoro AI system that picks up bugs in etoro's new mobile app and resolves them unattended. The app in question is the one etoro rebuilt in 2026 on a modern React Native stack, with most of the new code written with Claude Opus 4.8. The case study lists AutoFix together with AutoBuilder, which takes a Jira ticket to a shipped feature, as part of how AI gets fixes to etoro's traders.